Section 6, titled "Support and Warranties", of the Individual Contributor License Agreement v2.2 for Anthropic's claude-tag-plugins GitHub project makes support optional for contributors. The agreement, kept in the repository as CLA.md, says a contributor is not expected to support their Contributions, meaning the original works they intentionally submit to Anthropic, PBC, except to the extent they want to. A contributor may provide support for free, for a fee, or not at all.